**Getting a public `/mcp` URL for a local MCP App server**

An address such as `https://random-name.trycloudflare.com/mcp` is what Claude needs to reach an MCP App server (a Model Context Protocol server with an interactive UI) that runs locally on port 3001. It has two parts: a generated tunnel URL, and the `/mcp` path that you add to the end yourself. The generated part comes from `cloudflared`, started in a second terminal while the server is running:

```bash
npx cloudflared tunnel --url http://localhost:3001
```